# Case study: a document pipeline that calls a different Claude model at each stage

A publishing team's pipeline already produces OpenTelemetry traces, which are trees of spans (records of single operations). The pipeline calls Claude through the Anthropic SDK at three stages, and the team wants those calls visible inside the same traces. The SDK's OpenTelemetry support fits that need, because its spans show up in the observability platform nested in the application's own traces.

Before adopting it, the team compares each stage's model with the supported models.

**Tagging stage: `claude-haiku-5-5`.** It is supported. The other supported Haiku model is `claude-haiku-4-5-20251001`.

**Summary stage: `claude-sonnet-5-5`.** It is supported, along with `claude-sonnet-5-6`, `claude-sonnet-5` and `claude-sonnet-4-6`.

**Review stage: `claude-opus-4-8`.** It is supported. The team plans to move this stage to `claude-opus-5-6`, which is also on the list. The rest of the supported Opus models are `claude-opus-5-5`, `claude-opus-5`, `claude-opus-4-7`, `claude-opus-4-6` and `claude-opus-4-5-20251101`.

One engineer asks whether an experiment with another model family would stay within the supported set. Three Fable models qualify: `claude-fable-5-2`, `claude-fable-5-1` and `claude-fable-5`. Four Mythos models qualify too: `claude-mythos-5-2`, `claude-mythos-5-1`, `claude-mythos-5` and `claude-mythos-preview`.

All three stages pass the check. Once tracing is set up, a trace for one document can contain the SDK's spans for the tagging, summary and review requests, nested among the spans that the pipeline already records.